**I assumed the environment key in our self-hosted Claude Managed Agents cluster rotates itself in the background. Is that right?**

No. For the key that the Helm charts created, the only thing that renews it is the `helm upgrade` command for the `cma-server` chart. Whenever that command runs, it stores a new key in the Secret if the existing key expires within 60 days. An upgrade earlier than that doesn't meet the condition, and if nobody upgrades the server chart during the window, the key reaches the end of its 365 days unrenewed. Check the date with `kubectl -n cma describe secret cma-environment`. After a renewing upgrade, run `kubectl -n cma rollout restart deployment/cma-dispatcher` so that the dispatcher reads the new key.